The `diagnostics` result returned by Claude API cache diagnostics describes how the structure of two consecutive requests compares. It is computed independently of whether the prompt cache actually hit, so it is not a hit-or-miss indicator. It is meant to be read together with `usage.cache_read_input_tokens`, the usage field that drops to zero on a cache miss.